A former corporate controller, now reviewing equity research, finds plenty on sales growth in a draft and asks where the costs, collections and spending are explained. Under Task 5 of the initiating-coverage skill, which sits in the equity-research plugin of Anthropic's anthropics/financial-services repository, they belong in "Other Key Assumptions", the third part of Projection Assumptions, at 500-700 words. It covers five items. Gross margin evolution comes with specific drivers and a bridge. Operating expenses are given as R&D, S&M and G&A as a percentage of revenue. Working capital assumptions state DSO, DIO and DPO (days sales, inventory and payables outstanding) in specific days. CapEx appears as a percentage of sales, with justification. Tax rate assumptions complete the list. She checks the draft against those five items and marks any that are missing.